**Q: I'm working through Anthropic's Agent SDK workshop repo and none of the built-in specialists does what I want. Where do they live, and can I add my own?**

Yes, you can. In the anthropics/agent-sdk-workshop repository, the specialists sit in one shared Python module, `02-breakouts/_shared/subagent_library.py`. It ships with six sub-agents, meaning specialist agents that the main agent can hand work to. When your need falls outside those six, that module is where the new one goes: open it and write your specialist alongside the existing entries. The breakouts draw their sub-agents from this shared library, so once yours is defined there you can switch it on by name from any breakout's `config.py`.